The September and October 2026 Microsoft 365 updates for Windows, Version 2608 and 2609, can cause Office to open the Claude for M365 add-in on a new, empty storage folder. When that happens, earlier chat history and uploaded skills drop out of the add-in's lists, the Instructions field in Settings is blank, and in Outlook the Writing style field is blank too. The add-in can also ask the user to sign in or show its first-run screens again. A later update can trigger the same empty start. Anthropic is working with Microsoft on this behavior.